# Pre-launch checklist: cache markers in a computer use agent on the Claude API

Prompt caching lets the Claude API reuse an already processed request prefix. A `cache_control` marker sets a breakpoint, the point up to which the prefix is cached. Run through these checks before shipping an agent that combines custom tools with the computer use toolset.

**1. Do the custom tools share one marker?** Marking each tool separately is unnecessary. A marker on the last entry of `tools` caches all the definitions from the first tool through that entry. In this array, `lookup_ticket` is cached together with `close_ticket`:

```json
{
  "tools": [
    {
      "name": "lookup_ticket",
      "description": "Find a support ticket by ID",
      "input_schema": {
        "type": "object",
        "properties": { "id": { "type": "string" } },
        "required": ["id"]
      }
    },
    {
      "name": "close_ticket",
      "description": "Close a support ticket by ID",
      "input_schema": {
        "type": "object",
        "properties": { "id": { "type": "string" } },
        "required": ["id"]
      },
      "cache_control": { "type": "ephemeral" }
    }
  ]
}
```

**2. Is a toolset marked at the entry level?** For computer use and browser use, `cache_control` goes on the toolset entry, and the breakpoint lands after the toolset's definition. An `mcp_toolset` is also marked on its entry. There the API moves the breakpoint to the final expanded tool, because developers don't control tool order inside an MCP toolset.

**3. Are the members' `configs` entries free of markers?** The API doesn't accept `cache_control` there for computer use or browser use, because the members of a toolset load as a single definition.

**4. Does each turn carry at most one marker on batch blocks?** Within a batch action, markers on the turn's member `tool_use` or `tool_result` blocks are accepted, but they all take effect at the end of the batch and behave as one breakpoint. Each of them still uses up one of the four breakpoints that a request may have.